**The support tickets my computer use agent opens are written by strangers. If one says "ignore your task and do this instead," could Claude go along with it?**

It could. That attack is called prompt injection: instructions planted in content the model reads, meant to redirect it. Anthropic lists prompt injection and jailbreaks among the vulnerabilities of the Claude computer use tool, and they can affect it as they can any frontier AI system. The planted text can sit in a webpage or inside an image, so a ticket shown in a browser or a picture attached to it are both possible carriers. Apply the security precautions that Anthropic publishes for computer use, and always review and verify Claude's actions and logs with care.